On a company network that only permits listed hosts, a network engineer gets a ticket saying that Claude Code's installer can't fetch its release files. His firewall rule for the tool still names a Google storage address.

The download location moved. Starting with version 2.1.116, Claude Code and its installer use this address:

```
https://downloads.claude.ai/claude-code-releases
```

It replaced the earlier Google Cloud Storage location:

```
https://storage.googleapis.com/claude-code-dist-86c565f3-f756-42ad-8dfa-d59b1c096819/claude-code-releases
```

The switch applied to both the application and the installer, so a rule that covers only `storage.googleapis.com` misses the host they now contact for releases. He resolves the ticket by permitting `downloads.claude.ai` in the firewall.